Firing the same read twice does not make an unreachable system reachable; the second dispatch costs as much and yields the same status. On that reasoning the estate-and-tax-brief skill, part of the Claude for Financial Advisors plugin from Anthropic, bars re-dispatching in this case and leaves the offer of a manual fallback to Claude instead of the subagent that attempted the read. An advisor who hooks the system up later in the conversation starts a fresh request, not a retry. This handling is the Connector Placeholder Convention case, and its status is `NOT CONNECTED`.